A team lead at a game studio lets artists and designers install community skills and plugins in Claude Code. He noticed that some of these contain embedded shell snippets that get executed, and he has been reading each file by hand to find them.

A single setting covers his concern. `disableSkillShellExecution`, introduced in Claude Code 2.1.91 on April 2, 2026, turns off inline shell execution, meaning shell commands written directly inside these files. It reaches three places: skills, custom slash commands and plugin commands.

Because all three are affected, he should first check the studio's own custom slash commands. Any of them that rely on inline shell execution lose that ability too once the setting is in force.